An IT administrator has blocked shell commands for the sales department with a managed deny rule for the whole `Bash` tool. Several salespeople now use Cowork sessions in the Claude Desktop app, where shell commands run through `mcp__workspace__bash`, and he wonders whether he needs a second rule.

He doesn't. Claude Code applies deny rules that name the whole `Bash` or `WebFetch` tool to Cowork's `mcp__workspace__bash` and `mcp__workspace__web_fetch` tools. This managed rule stops Claude from running shell commands in Cowork too:

```json
{
  "permissions": {
    "deny": ["Bash"]
  }
}
```

A blocked call names the Cowork tool in its message: `Permission to use mcp__workspace__bash has been denied.` The carry-over works for deny rules only. Claude Code never applies a `Bash` allow rule to `mcp__workspace__bash`.